A problem that existed before a pull request was opened does not belong in that pull request's review, and neither does code that only resembles a bug. Pedantic nitpicks, anything a linter will catch and issues carrying lint ignore comments are dropped as well. General quality concerns survive only when a CLAUDE.md guideline file covers them. These categories are what Anthropic's Code Review Plugin filters out as false positives.